Half-remembering a feature from a conference talk, Diego Fernández types its name from memory into the Python backend of his meal-kit customer chat. He knows the feature is called context editing, so he guesses a value beginning with those words and tacks on a plausible date.

Guessing does not work reliably with Claude API betas. A beta name must always be sent exactly as that feature's documentation states it. Names typically look like `feature-name-YYYY-MM-DD`, but that pattern describes them and is not a recipe for building one. The context editing beta is actually named `context-management-2025-06-27`. With the Python SDK, the name goes in `betas`, and the SDK sends the `anthropic-beta` header:

```python
client = Anthropic()

response = client.beta.messages.create(
    model="claude-opus-5-6",
    max_tokens=1024,
    messages=[{"role": "user", "content": "Hello, Claude"}],
    betas=["context-management-2025-06-27"],
)
```

An invalid name returns a `400` error.